"AI Fluency for small businesses" is a course on Claude Academy for small business owners and their staff. It helps them develop practical skills for collaborating with AI through the 4D Framework, whose four competencies are Delegation, Description, Discernment, and Diligence. The lessons apply that framework to everyday business tasks such as research, handling customer data, and running operations. Throughout, the course keeps attention on staying true to the business's own mission and values.